**Is there a way to stop staff from using Claude on their phones with their work login?**

Yes. Claude has a setting called Mobile app restriction, which decides whether members of your organization can use the Claude Mobile apps with their work account. It's offered on Team and Enterprise plans. The people who can use it are Owners, Primary Owners, and users whose custom role includes Owner access.

How finely you can apply it depends on your plan. On a Team plan, you set one option for the whole organization. Restricting by role, so that only certain people are affected, is limited to Enterprise plans. The setting covers the mobile apps only, so Claude on the web remains reachable from a phone's browser.